**Do I have to choose between operator authority and a warm cache? It feels like system-level instructions always cost me a reprocess.**

You can have both. The reprocessing comes from editing the top-level `system` field, which sits near the start of the prefix that prompt caching matches. A mid-conversation system message, available in the Claude Messages API on supported models such as `claude-opus-5-6`, goes at the end of `messages` instead:

```json
{"role": "system", "content": "From now on, write all SQL as parameterized queries."}
```

Nothing ahead of that entry changes, so the existing cache entry still matches, and the appended message is the only part processed as fresh input. It also keeps the priority of an operator instruction rather than being read as end-user text. If your model lacks support, migrate or fall back to the top-level `system` field.